Creating a website, a page or a blog post with AI, directly from Claude, is the first capability that one plugin in the Claude marketplace describes. Its listing says the extension "lets you create websites, pages, and blog posts using AI directly from Claude." The plugin in question is Lindo AI, the extension of a website builder platform that presents itself as being for agencies.